**The `thinking` parameter in the Messages API**

The `thinking` parameter of the Claude Messages API controls thinking, the reasoning Claude does before it answers. Thinking is on by default in the Messages API. A request can turn it off with the following value, but only on models that accept that value:

```
thinking: {"type": "disabled"}
```

There are also cases where thinking is off by default. In those cases, setting `thinking` in the request turns it on.